**We're torn between Tinyphone, a Gabb phone, and just using Screen Time. Does the Claude plugin have anything to help us weigh them up?**

It does. The Tinyphone plugin for Claude includes a skill named `tinyphone-compare`, which compares Tinyphone with several alternatives. It covers Screen Time and Assistive Access. It covers kid phones: Gabb, Bark Phone, Pinwheel and Troomi. For an older parent, it compares Tinyphone with Jitterbug. It also covers dumb phones, namely Light Phone, Wisephone and Punkt. Both Gabb and Screen Time are therefore on its list. Tinyphone itself, per its marketplace listing, keeps only the apps you choose on a kid's or a parent's iPhone.